**Default 3, maximum 20**

Three cycles by default, and never more than 20: those are the figures for how many eval→revision rounds a defined outcome gets before giving up. A deployment's value can be read, though not set, through the `anthropic_beta_deployments` data source of the Anthropic Terraform provider. It is a Number called `max_iterations`, located in the `user_define_outcome` event under `items.initial_events`.

```text
user_define_outcome
  max_iterations   # eval→revision cycles before giving up
```